**Skills are basically tools, right? So in Claude Managed Agents I add the `xlsx` skill to the `tools` array?**

No, skills have their own top-level `skills` array on the agent, separate from `tools`. Each entry's `type` says where the skill comes from. An Anthropic skill such as `xlsx` uses `"type": "anthropic"`, and one you created uses `"type": "custom"` with its skill ID. The two kinds can be mixed in one CreateAgent body:

```json
"skills": [
  { "type": "anthropic", "skill_id": "xlsx" },
  { "type": "custom", "skill_id": "skill_abc123", "version": "1" }
]
```

The limits differ too: `skills` takes up to 500 entries and `tools` up to 256. Creating the agent requires the beta header `managed-agents-2026-04-01`, although the Skills API itself is out of beta and needs none.